If Claude can still write to a GitHub repository from Slack after you made it read-only, check whether a second Claude Tag Bundle grants write access in that channel. Such a grant remains effective. Placing a repository in one Bundle's `read_only_repositories` list with the Claude Tag API, a beta for Claude Enterprise organizations only, is therefore no guarantee against writes.